A chief compliance officer reviews the client-facing material her advisors write and would like help deciding which drafts deserve a closer look. She also wants to put the firm's use of AI in writing.

The Compliance and AI policy skill in Anthropic's Claude for Financial Advisors plugin, a bundle of advisor skills and connectors, supports both tasks. It highlights content that may warrant additional compliance review based on criteria the user configures, and it screens client-facing language against the SEC Marketing Rule to flag potential issues. It helps firms document review activities within their existing governance and recordkeeping processes. It also includes a self-guided AI-policy workflow that helps firms document their use of AI under SEC rules.

The skill flags and documents. Anthropic states that compliance determinations remain subject to human review and approval, so the final call stays with her.